**Where do lifecycle hook scripts go for a Claude Code self-hosted runner?**

*I've written a `post-session` script. How does the runner know where to look for it?*

You give the runner a directory. Pass `--hooks-dir <path>`, or set `SELF_HOSTED_RUNNER_HOOKS_DIR`, to name the directory that holds your lifecycle hook scripts, such as the `post-session` hook that runs when a session ends. There is no default location, because the setting is unset until you provide one.

```bash
claude self-hosted-runner \
  --environment-secret-file /etc/claude/secret \
  --hooks-dir /etc/claude/hooks
```

If the flag and the environment variable are both set, the flag takes precedence. The runner is the process that executes Claude Code cloud sessions on your hosts in a self-hosted environment, which is in public beta on Team and Enterprise plans.